**How to find the portfolio features in OKX-Global-ATK-Simple**

OKX-Global-ATK-Simple, a Claude marketplace plugin, lets a user monitor their own portfolio on the OKX crypto exchange. These steps show what that monitoring covers and which tool names to look for.

**1. Note how access works.** Portfolio monitoring happens via OAuth. The plugin's OKX connector is read-only.

**2. Decide what to check.** The listing names five things that can be monitored: balances, positions, earn holdings, transaction history and fees.

**3. Look through the account tools.** Eleven listed tools begin with `account_`. Grouped here by the words in their names, they are:

- Balance: `account_get_balance`, `account_get_asset_balance`
- Positions: `account_get_positions`, `account_get_positions_history`
- Bills: `account_get_bills`, `account_get_bills_archive`
- Maximums: `account_get_max_size`, `account_get_max_avail_size`, `account_get_max_withdrawal`
- Fee and configuration: `account_get_trade_fee`, `account_get_config`

**4. Turn to the earn tools.** Five more tools begin with `earn_`: `earn_get_savings_balance`, `earn_get_lending_history`, `earn_get_lending_rate_history`, `earn_get_fixed_order_list` and `earn_get_flash_earn_projects`. After them, the list shows one tool with a different prefix, `event_browse`.

Every account tool and earn tool name contains `get`, which is consistent with the connector's read-only access to OKX, an exchange that the plugin's listing counts among the largest for crypto.